A forum post claims the new major release of Claude's Python client is out; a reply insists it is not. The developer of a knitting-pattern explainer would like to see the list of releases herself.

PyPI holds the answer for `anthropic`, the Python SDK for the Claude API, and there are two ways to ask. One uses pip:

```bash
pip index versions anthropic
```

The other fetches the package's JSON record, where the keys under `releases` are the published versions:

```bash
curl -s https://pypi.org/pypi/anthropic/json
```

Either check serves before a 0.x to 1.x upgrade, where the point is to confirm that a 1.x release is actually published. If the list contains 1.x versions, she takes the newest of them as her target. If it contains none, she holds off on writing a 1.x requirement.